The anthropics/skills repository on GitHub is where Anthropic publishes example skills for Claude, and they can be used as templates. The examples are at https://github.com/anthropics/skills/tree/main/skills. A skill is a directory with a skill.md file that gives Claude specialized knowledge or a workflow. Skills are available on Free, Pro, Max, Ultra, Team and Enterprise plans with code execution enabled.